Tomás maintains a small wrapper library that his team uses to call Claude. It maps status numbers to exception classes, and one day a response arrives with status 529, which his lookup table doesn't break down any further.

On the Claude API Messages endpoint (`POST /v1/messages`, beta Create a Message), two listed error codes carry HTTP status 529. They appear in the response body at `error.details.error_code`:

- `compaction_unavailable`
- `resumption_token_check_unavailable`

Tomás can branch on that field rather than on the status alone. For `resumption_token_check_unavailable`, the server temporarily cannot check `resumption.token`; the token stays usable, and the right action is to send the same request again.

His wrapper also needs a path for streaming calls. Once a stream has started, the status is already 200, so errors are identified by `error.details.error_code` when present and by `error.type` otherwise.